Callers to a marina's berth-booking assistant want an answer without a reasoning pause, although the assistant checks tides and availability with tools. Its developer sends `thinking: {type: "disabled"}` to Claude Sonnet 5.5 and gets a 400 that begins `To turn thinking off on this model, send "thinking": {"type": "between_tools"} instead of {"type": "disabled"}.`

Claude Sonnet 5.5 has its own off setting:

```json
{
  "model": "claude-sonnet-5-5",
  "thinking": {"type": "between_tools"}
}
```

With `between_tools`, Claude Sonnet 5.5 does not think before responding. The short updates that it writes between tool calls still come back as thinking blocks, so the assistant's response handling has to expect that block type even with thinking off. The setting works at effort `high` or below, and no other model accepts it.

The alternative is to leave thinking on and choose a lower effort.